**Lecture notes: what a mid-conversation advisor nudge is, and who it is for**

Two models share the work when a Messages API request includes the advisor tool (beta, header `advisor-tool-2026-03-01`). The *executor* is the faster, cheaper model that generates most of the tokens. The *advisor* is a higher-intelligence model that the executor can consult mid-generation for a plan or a course correction.

*The technique.* Some executors ask for advice less often than they should. The nudge addresses this from the client side: it is a prompting pattern written into your own agent loop. If a Haiku executor finishes its first assistant turn without an advisor call, your code sends a short reminder as one more user message before the second assistant turn. A suitable wording is:

> You have not consulted the advisor yet. If the task has a non-obvious design decision or a failure mode you haven't ruled out, call advisor now before committing to an approach.

*The timing constant.* Anthropic's example loop defines `NUDGE_TURN = 2`. The value is the assistant turn ahead of which the reminder goes in, provided that no advisor call has occurred so far. Turn 2 is the default because by then the executor has typically oriented on the task and has not yet settled on an approach.

*The evidence.* Claude Haiku 4.5 is the executor that gained in Anthropic's testing, with task pass rates rising by roughly 7 percentage points. It also reacted quickly: with the reminder at turn 2, 98 percent of nudged Claude Haiku 4.5 attempts called the advisor immediately.

*The exclusion.* A system prompt that already urges restraint, such as "reserve the advisor for genuine uncertainty", rules the technique out. That instruction and the reminder pull in opposite directions, so such an agent gets no nudge at all.